The `PATH` under which Claude Code ran git became stricter for three operations in version 2.1.326, released November 16, 2026: worktree creation, `/teleport` and IDE checkouts. The release warned that, because of the stricter `PATH`, a git filter or a git helper may need to be given by its full path.